**Bringing in a supplier after the diagnosis**

At an auto repair shop, the mechanic and the assistant first work out what is wrong with the car. Only then does the mechanic pick a parts supplier, each of which runs its own remote server. Today the app closes the chat and opens a new one with a pasted summary.

Claude Platform's Messages API supports adding a Model Context Protocol (MCP) server partway through a conversation. The capability is in beta and needs two names on the request. One is `inline-tools-2026-09-15`. The other is an MCP connector header, which lets the API reach remote MCP servers, in a version that supports pinned tool lists: `mcp-client-2026-09-15` or `mcp-client-2026-11-21`. Send just one of those two, chosen from what your platform accepts.

In the Python SDK, pass both names to `client.beta.messages.create`:

```python
betas=["mcp-client-2026-11-21", "inline-tools-2026-09-15"]
```

Over HTTP, the same names go in the `anthropic-beta` header, separated by a comma.